Live previews in Claude Managed Agents stream assistant text incrementally through `event_delta` events, and they are best effort. Under load, the server may shed the deltas for an event. The client then holds a contiguous prefix of the text and gets no further deltas for that event. Shedding does not affect the buffered `agent.message`, the completed event emitted after the model request finishes, which still arrives whole. For that reason an accumulated preview must never be treated as the final text.